Two mismatches, two tunnel states and one organization-level block all end in the same log message from the tunnel client of a Claude Enterprise MCP tunnel. The mismatches are a connect token that belongs to a different tunnel and a tunnel ID that isn't the one on the tunnel's page. The states are an archived tunnel and a research preview tunnel for chart 2 or earlier, labeled "This is a beta tunnel". The block is a plan or compliance configuration that excludes tunnels. In all five cases, the message is `invalid credential`.